**Logging evidence of prompt cache hits from C#**

Marking content for caching is one step, and confirming that hits occur is another. A C# service that calls the Claude API's Messages endpoint finds that confirmation in the token usage attached to each response, so a log line after the call is enough to record it. The two C# SDK properties to record are `response.Usage.CacheReadInputTokens` and `response.Usage.CacheCreationInputTokens`.

```csharp
var response = await client.Messages.Create(parameters);
var read = response.Usage.CacheReadInputTokens;
var created = response.Usage.CacheCreationInputTokens;
Console.WriteLine($"read={read} created={created}");
```

The variable `parameters` is a `MessageCreateParams` that includes a `CacheControl` marker.